A 3D-printing service's quoting agent pulls in a skill from a GitHub branch. The branch has new commits, yet repeated deploys leave the agent's copy of the skill unchanged.

`ant apply`, the `ant` CLI command that syncs Claude API resources with files, accepts a skill reference as a GitHub URL of the form `https://github.com/<owner>/<repo>/tree/<branch>/<dir>`. It downloads that directory, uploads it, and pins the skill to the resolved commit, which is recorded in the lockfile `claude-lock.json`. Ordinary runs keep that commit even after the branch moves.

Passing `--upgrade` re-resolves skills referenced by GitHub URL:

```bash
ant apply --upgrade
```

If the repository is private, `GITHUB_TOKEN` must be set. The developer commits the updated `claude-lock.json` afterward, so that later runs stay on the newly recorded commit.